Lena leads quality checks for a travel-planning bot. Her reviewers keep disagreeing over itineraries that satisfy three requirements out of four: some pass them, others fail them. Now she is writing a prompt so Claude can do the scoring, and she needs a clear rule for those borderline cases.

The grader prompt in the Claude Cookbook recipe "Building evals" (March 3, 2024) settles this with an all-or-nothing standard. A grader prompt is the message that gives Claude an answer plus a rubric, meaning the written criteria for a correct answer. The recipe's version includes this sentence:

```text
An answer is correct if it entirely meets the rubric criteria, and is otherwise incorrect.
```

Under that rule there is no partial credit. An itinerary that misses one rubric requirement is labeled incorrect, and only one that meets every criterion counts as correct. Lena can copy the line into her own grader prompt.